A controller at a crypto fund notices that activity on Arbitrum never reaches the books, and she suspects the chain was switched off for her organization. She asks Claude Code, with the TRES Finance plugin installed, to turn it on.

The plugin's tres-settings-management skill gives Claude a four-step "Enable Arbitrum" workflow. Claude first runs `admin { disabledPlatforms }` and confirms that ARBITRUM is in the list. It then shows "ARBITRUM: Disabled → Enabled" and asks for approval, since the skill requires confirmation before any mutation (a write to the TRES MCP GraphQL API). Only after she agrees does Claude execute:

```graphql
mutation {
  setPlatformCollectionStatus(
    platformCollectionStatuses: [{platform: ARBITRUM, enabled: true}]
  ) {
    success
  }
}
```

With `enabled: true`, the platform will be collected in commits.